**Q: I remove unused MCP tool definitions in the middle of conversations to save tokens, but my token costs seem to have gone up. How is that possible?**

Prompt caching is a likely cause. Most model providers cache the prompt prefix, and that prefix includes the `tools` array. When your Model Context Protocol (MCP) host adds or removes tool definitions mid-conversation, the cache is invalidated. The resulting cache miss can cost more tokens than the definitions you took out. This is the tension with progressive discovery, the pattern of loading definitions only when needed: changing the `tools` array as the conversation goes works against the cached prefix. Consult your provider's caching documentation for how it applies to you.